**When the second request should still know `totals`**

Ingrid runs a small weather research group. Her agent computes a Python variable called `totals` in one request, and her workaround is to paste the values back into the next prompt so that the analysis can continue.

The fitting feature is REPL state persistence in the Claude code execution tool, added in version `code_execution_20260120` of the beta Claude Messages API (`POST /v1/messages`). With it, the Python interpreter state, variable bindings included, persists from one request to another. The JSON `tools` entry is:

```json
{"type": "code_execution_20260120", "name": "code_execution"}
```

Declaring the version is only part of the setup. Persistence applies with programmatic tool calling, and the state carries across requests that reuse the container. Ingrid checks that her agent uses programmatic tool calling and that the follow-up request reuses the container before she drops the pasting step.